`user_id` is the only identifying detail inside `attested_by`, the object in the Compliance API's Security posture response that records who attested to a control. No name or email address comes with it. The value starts with `user_` and equals the `user_id` of the `actor` on the attestation activity, so the two records can be matched. For the name and email address, the List organization users endpoint provides both for each current member of the organization.